**Claude Message Batches API limits per tier? Need the numbers.**

A batch request is one part of a Message Batch, and RPM means requests per minute. The standard limits by usage tier, shared across all models, are:

| Tier | RPM | Batch requests in processing queue | Batch requests per batch |
| --- | --- | --- | --- |
| Start | 1,000 | 200,000 | 100,000 |
| Build | 2,000 | 300,000 | 100,000 |
| Scale | 4,000 | 500,000 | 100,000 |

Moving up a tier raises the RPM limit and the queue size, but a single batch tops out at 100,000 batch requests on Start, Build and Scale alike. A 150,000-item workload has to be split into at least two batches on any of those tiers.